**values.yaml is done and reviewed. Surely the MCP tunnel install needs an extra flag since I'm supplying my own certificates instead of using federation?**

No extra flag is needed. The choice between programmatic access (Workload Identity Federation) and manual provisioning lives in `values.yaml`, so both paths end with an identical command:

```bash
helm install mcp-tunnel \
  oci://us-docker.pkg.dev/anthropic-public-registry/charts/mcp-tunnel \
  --version 2.1.0 \
  --namespace mcp-tunnel --create-namespace \
  -f values.yaml
```

That pulls version 2.1.0 of Anthropic's chart from the OCI registry and installs it as release `mcp-tunnel` in the `mcp-tunnel` namespace, deploying the tunnel stack as a single Deployment attached to your tunnel. Keep in mind that MCP tunnels on Claude Platform are in research preview, and you have to request access to try them.